**Q: I've used connectors that only let the assistant add new items. How much can Claude change on an existing task in Taskaid?**

Claude can both create tasks and update existing ones once Taskaid, a personal workspace for task management and day planning, is connected. Seven kinds of update are available. Claude can rename a task, edit its note, schedule it, set a reminder, move it between lists, star it or mark it done. For example, you could ask Claude to rename "call plumber" to "call plumber about the kitchen tap," schedule it for Friday and set a reminder. Deletion is not among the options, because no tool in the Taskaid connector deletes anything.